The initial events of a scheduled deployment in Claude Managed Agents (beta) start the work of each session the cron schedule launches. At least one is required, and its type is either `user.message` or `user.define_outcome`. When the deployment is defined in a file for `ant apply`, the text placed below the file's frontmatter is turned into that `user.message`.